Students on an online history course ask Claude questions about one long set of lecture notes, and the app resends those notes in full each time. The developer has begun storing past answers in a lookup table to save money, but students rarely phrase a question the same way twice, so the table seldom helps.

Prompt caching in the Claude API suits repeated material like these notes, and a developer uses it through `cache_control`. Everything needed to adopt it is at `https://platform.claude.com/docs/en/build-with-claude/prompt-caching.md`. That page shows how `cache_control` is used and gives implementation examples to adapt. It lists the cache durations, which matter here because student questions arrive unevenly through the day. It also sets out the pricing benefits, so the developer can estimate savings before retiring the lookup table.